The signing secret of an organization webhook endpoint (Claude API, beta) is encrypted with the default workspace's customer-managed encryption key at two moments: when the endpoint is created and when the secret is replaced. An update to the endpoint doesn't encrypt it. The `name` and `description` follow a different rule, coming under the key at creation or on any update. All of this applies only if the default workspace uses such a key.